With several agents reading contracts at the same time, one of them may need a tool that only your code can run. In Claude Managed Agents (beta), those agents work in the threads of a workflow run, an execution of a program that the session's agent wrote. The session goes idle with `requires_action` when a thread waits on you and no thread is working, so a waiting thread can coexist with a session that shows `running`. Don't save your answers for that idle. Respond to each call as its `agent.custom_tool_use` event arrives.